A developer inherited a teammate's Claude Code settings and found a `taskOutputMaxChars` line in them. She changed the number, hoping Claude would see more of a long background test run, and nothing happened on her up-to-date install.

The key no longer does anything. Claude Code removed `taskOutputMaxChars` in v2.1.277, together with the `TaskOutput` tool it sized. On current versions, Claude reads a background task's output file with the `Read` tool instead, and setting the old key has no effect.

Through v2.1.276, the key set the number of characters of a background task's output that Claude received inline when it read the task with `TaskOutput`. That explains why it appeared in her teammate's older file.